Diego writes tools for a newsroom. His Claude Code mod handles the model's reply as it streams in, and he wants to test that code with a fixed reply, with no network or sign-in.

No model runs under `claude plugin test`, so he supplies the reply with a stub, a function registered with `on` that answers in Claude Code's place. The event for one request to the model is `turn.step`, and its stub is an async generator. Each `yield` is one piece of the model's streamed reply, and the return value is the result of the whole request:

```typescript
on('turn.step', async function* ($, e) {
  yield { kind: 'text', index: 0, text: 'ok' }
  return { turnId: e.turnId, index: e.index, answer: 'ok', toolUses: [], stopReason: 'end_turn', usage: null }
})
```

His test then fires `$.turn.step` and reads the stream to its end to get that result.